**Q: A tool call in my Claude Managed Agents session stopped and is waiting on something. Who is supposed to respond, and from where?**

Your application responds. When the toolset carries `"permission_policy": {"type": "auto"}`, a tool call can pause until you approve it:

```python
"default_config": {"enabled": True, "permission_policy": {"type": "auto"}}
```

The place to answer is the loop in your Python code that streams the session's events. What you send depends on whether a person is present. With someone watching the run, the paused call can be decided by that person. With nobody watching, answer `deny`. One pattern to rule out entirely is a handler that replies `allow` to each paused call no matter what it is: never write the loop that way.